Assumptions come first, then evidence, then fixes, then decisions: that is how findings are written up after repairing history edits that invalidate `thinking` blocks on Claude API models such as Claude Mythos 5.2. The write-up states scope, traffic classes, platform and model, enforcement status and quality bar before giving the baseline. Causes found precede changes. After those come causes measured and decided, reasoning lost by routing, and one section covering the production setting, CI replay and alert. Next step or approvals needed is last. This sequence is the section order of a preserved-thinking migration report.